**Export, license and Git rules in the workshop's CLAUDE.md**

The CLAUDE.md of the Eval-Driven Agent Development workshop in anthropics/cwc-workshops gives Claude rules for exports, license headers and Git. Exports are always named, and `export default` is not used. All `.ts` files need this license header at the top:

```
// Copyright 2026 Anthropic PBC
// SPDX-License-Identifier: Apache-2.0
```

The Git rule is written in capitals: "DO NOT COMMIT ANYTHING UNLESS EXPLICITLY ASKED BY THE USER."